**Design review: adding server-side fallback to a Claude Platform chat service**

*Proposal.* The service should let another model take over when a request is refused. Claude Platform documents a server-side way to do this, using the `fallbacks` request field, and a client-side way, using middleware in the SDKs. The proposal picks the server-side option. The comments below point to the "Refusals and fallback reference," where the fields, rules, and limits for refusals, fallback, and fallback credit can be looked up.

*Comment 1: model choice.* The proposal names a second model without justification. Fallback models are the ones that can take over a refused request, and they are documented. Confirm that the chosen model is among them, and note what the request must change when it takes over.

*Comment 2: request settings.* The `fallbacks` field has rules. Please check the planned value against them, work out how each attempt's settings resolve, and review how server-side fallback combines with the other features that the service uses.

*Comment 3: speed.* The service runs with fast mode. Rules determine the speed of a fallback attempt, and the needed settings are given for each way of falling back. Add the server-side setting to the design.

*Comment 4: responses.* Some endpoints stream and others do not. The contents of a response after a server-side fallback are defined for both cases, so the parser needs tests for each. Because conversations continue, the design should also record what gets sent back on the next turn.